`group:read:settings` and `group:update:settings` are the granular OAuth scopes for reading and updating a Zoom group's settings. Two parallel pairs exist: `group:read:lock_settings` with `group:update:lock_settings` for locked settings, and `group:read:registration_settings` with `group:update:registration_settings` for a group's webinar registration settings. The scopes reference in the partner-built Zoom plugin for Claude (anthropics/knowledge-work-plugins) lists each of these with an `:admin` or `:master` suffix.